**Got a copy-paste system prompt line for making Claude Fable 5.1 keep a human reviewer in the loop?**

This one suits pair programming and other human-in-the-loop work:

```text
Before you start, say in a line what you're about to do; brief updates while you work help the user follow along. Close with a short recap that stands on its own — what you found, what you did, and what's next — so a reader who only sees the last message has the full picture.
```

It tells Claude Fable 5.1 when to write user-facing text (at the start, during the work, at the end) and what that text should contain. Add it after confirming that your client receives progress updates and after removing any prompt lines that suppress narration.